Plain HTTP addresses in two places keep self-hosted Claude Managed Agents 0.20.0 from coming up. The first is the address of your secret manager, which has to begin with `https://`, including where a variable such as `AWS_ENDPOINT_URL` supplies it. The second is the token issuer, configured as `issuer_url`. If that value begins with `http://`, move the issuer to HTTPS as part of the upgrade.